For a weekly digest that reads like a real Sunday evening publication, a prompt to Claude can request standfirsts, desk attributions, left-bordered pull quotes and Chart.js charts that cite their sources. It can call for tightly leaded type that resembles print, while ruling out bright colors, rounded corners, shadows and gradients. Claude Academy's example prompt for a company newsletter groups these instructions under one label, a British newspaper aesthetic.